A variance that shrinks as the year goes on is normal, since it reflects improving forecast accuracy. Other patterns can reveal systematic bias. Results that keep coming in favorable may reflect sandbagging, an overly conservative budget, while steady unfavorable results may reflect an overly aggressive budget or execution issues. An unfavorable gap that widens suggests deteriorating performance or unrealistic targets, and volatility suggests an unpredictable business or weak forecasting methodology. These five readings form the variance trending guidance in the variance-analysis skill of Anthropic's finance plugin, part of the knowledge-work-plugins repository.